The `status` subcommand of `ant auth` belongs to `ant`, the command-line interface for the Claude API. It confirms the organization and the workspace that your CLI login is attached to. It also prints a warning when an environment variable is overriding that login, so one command covers both the identity of the login and whether something in the shell is taking priority over it.

```bash
ant auth status
```